After a refusal from claude-fable-5-1, the builder of a budgeting assistant would rather have a second model produce a clean answer than inherit the partial one. The turn ran server tools in a container, and she is unsure which `container` value to send.

On the Claude API with Resumable Messages enabled (beta, header `resumption-2026-10-08`), a refusal of type `available_on_other_model` can be retried with its resumption token on another allowed model within 5 minutes. The contents of `messages` decide the outcome. If `messages` has none of the turn's complete blocks, the other model starts the turn again. The same happens when no block completed before the refusal.

In a fresh start, server tools can run again. The client discards the turn's blocks and sends `container` as the first request of the turn did.